**Scaffold script not running, and no files left to inspect**

*Two puzzles with my Claude Code plugin evals. My case has a `scaffold_script`, but it never seems to execute. And I want to look at what Claude actually produced in a run. What am I missing?*

Both behaviors depend on `claude plugin eval` flags that are off by default.

- `--scaffold` runs each case's `scaffold_script`. Having the field in the case isn't enough, so pass the flag.
- `--keep-temp` keeps every run's sandbox directory and prints its path, so you can open it and debug what Claude produced.

The two can go in one command, run from the plugin root:

```bash
claude plugin eval . --scaffold --keep-temp
```